Searching the Plugins API for a plugin made by Anthropic turns up nothing, since those plugins aren't listed there. The workaround has three moves on one Bundle that ought to run the plugin: read, add in claude.ai, read again. Whichever ID is new on the second read belongs to the plugin, and it's valid for other Bundles too. The reads use the Claude Tag Bundle plugins endpoints, part of the beta Claude Tag API for Slack, limited to Claude Enterprise organizations.